# One folder for everything is the wrong layout

To stay tidy, a developer of a fitness-coaching service wants to put the database backup and both key files in one folder and copy it to storage. The service runs on self-hosted Claude Managed Agents, and the backup is the `age`-encrypted dump taken before an upgrade.

The two key files have different homes:

- `cma-backup.agekey` is the private key. It must be stored apart from the backups. It also has to be kept safely, because the backup can't be restored without it.
- `cma-backup.agepub` is the public key. It stays in the current directory, since the backup command reads it there through `age -r "$(cat cma-backup.agepub)"`.

The private key matters for rollbacks: the upgrade's migration, a database schema change, can't be undone, and rolling back might require restoring a backup. The developer moves `cma-backup.agekey` elsewhere and leaves the public key where the command runs.